Autocomplete hints in a legal-citation editor have to come back fast or not at all, while the same app's long document reviews can take their time. The developer has been building a second Claude API client object only to give the hints a shorter wait.

One client is enough. In the Anthropic Python SDK, `with_options()` overrides client settings for a single call and does not mutate the client, so the document reviews keep their original configuration:

```python
client.with_options(timeout=5.0, max_retries=5).messages.create(
    model="claude-opus-5-6",
    max_tokens=1024,
    messages=[{"role": "user", "content": "Hello"}],
)
```

Here `timeout=5.0` is a limit in seconds and `max_retries=5` is the retry count, both applying to this request to `claude-opus-5-6` alone. The next call made directly on `client` runs with the settings the client was created with.